Running an agent's bash commands, file operations and code inside your own VPC is possible in the Claude Managed Agents beta. You supply `ANTHROPIC_ENVIRONMENT_KEY` and launch a worker, for example from the shell:

```
ant beta:worker poll
```

`EnvironmentWorker.run()` is the SDK alternative for launching it. If the agent uses memory stores, the SDK worker handles them by syncing a local copy. This arrangement is called a self-hosted sandbox, and `config:{type:"self_hosted"}` selects it.